Confirming that a saved SSH connection, deployed through the `sshConfigs` managed settings key, reached a user's computer starts with restarting Claude Desktop on that computer. The connection's name should then be listed beneath **SSH** or **Other machines**. If it isn't in view, the next step is opening the row labeled **SSH**, **More**, or `Show <count> more`. For users signed in with a Claude account, administrators make this check of their SSH settings keys in the **Code** tab's environment selector.